Telling Anthropic who an end customer is isn't a precondition for attributing Claude API requests to them. You can create a user profile and send its ID without supplying any identifying details. If you do want to describe the customer, the real name is one choice, and a hash can stand in for a name you aren't able to share; that hash belongs in `external_user_details.name_hash`, with `name` left out. An email address has no field of its own on a user profile, and its hash is sent as `external_user_details.email_hash`.